Tools, resources and prompts, the three core primitives of an MCP (Model Context Protocol) server, each match a different need. Tools give Claude new capabilities. Resources bring data into an app for its UI or for context. Prompts provide predefined workflows for users. This mapping is a high-level guideline meant to help with picking the right primitive for a specific use case.